Four ratings from 1 to 10, one each for type encapsulation, invariant expression, type usefulness and invariant enforcement, describe how well a type is designed. A developer would want them when adding new types, when creating a pull request that involves data models, or when refactoring existing type designs. These ratings come from `type-design-analyzer`, the agent devoted to type design quality and invariants in the PR Review Toolkit plugin of Anthropic's `claude-plugins-official` repository.